# Worked example: one day, a laptop and a tablet

Mara uses a flashcard app that offers signing in with Claude, a Beta Service. The app requests only sign-in scopes: `openid email profile offline_access`.

**09:00, laptop sign-in.** The token response lists those four granted scopes in `scope`. Because `openid` is among them, it has an `id_token`, the one field that identifies Mara. Because the sign-in included `offline_access`, it has `refresh_token` and `refresh_token_expires_in`, a count of seconds. Without that scope, both would be missing. The app validates the ID token, a signed JWT, and then reads its claims.

**09:10.** The ID token expires, 10 minutes after the time in `iat`.

**10:00.** The `Bearer` access token reaches the end of its `expires_in` of `3600` seconds. The app loses nothing, since sign-in doesn't use that token.

**13:00, access check.** To confirm that Mara's access hasn't ended, the app sends a token request with a narrower scope, made up only of scopes that she approved:

```text
grant_type:    refresh_token
refresh_token: <current refresh token>
scope:         openid offline_access
```

The new ID token carries fewer claims than one from a sign-in.

**15:00, full refresh.** This time the app omits `scope`. It receives every scope that Mara approved and that is still on for the app, even though the previous refresh was narrower.

**18:00, tablet sign-in.** Mara signs in again. Both sign-ins have `offline_access` and only sign-in scopes, which is the case where a new sign-in can end the earlier tokens, including those on another device. The laptop's refresh token stops working at the tablet's code exchange, and the laptop's access token stops within a few minutes.